While reviewing a colleague's ticket bot, a product designer notices that the labels beside each detail read like sentences. One says "The current status of the request" next to the single word "Active". She wants a rule that she can point to.

The message card reference in the partner-built Zoom plugin (anthropics/knowledge-work-plugins) supplies one for Zoom Team Chat chatbot cards: keep keys concise and values informative. It concerns the `fields` component, which displays key-value pairs in columns. The key is the label and the value is the information. The recommended form is:

```javascript
{ "key": "Status", "value": "Active" }
```

The reference shows this as a key that is too long:

```javascript
{ "key": "The current status of the request", "value": "Active" }
```

The long key is well under the 256-character limit for keys, so this is formatting advice rather than a size restriction.